Priya leads a small team building a booking app. Every week she explains to Claude Code, again, how her team structures a feature and which practices it follows. She wants to write that knowledge down once and keep it with the project.

What she needs is a skill. The claude-automation-recommender skill, part of the claude-code-setup plugin in the anthropics/claude-plugins-official repository, has a skills reference file that defines skills as packaged expertise with workflows, reference materials and best practices. That matches what Priya keeps retyping: steps to follow, material to consult and rules of good practice.

A project-specific skill is created as a file at this path, where `<name>` is the name of the skill:

```
.claude/skills/<name>/SKILL.md
```

For a skill called `my-skill`, Priya creates `.claude/skills/my-skill/SKILL.md` and writes her instructions in it.